Porting a setup tool from Go to Java, a developer at a car-wash membership company copies the field names across unchanged, and they don't match the Java SDK. The tool creates environment variable credentials on a self-hosted Claude Managed Agents server, so that agents' commands can call a service while holding only a placeholder.

The Claude SDKs spell the fields differently by language:

| Field | C# and Go | Java and PHP |
|---|---|---|
| `networking` | `Networking` | `networking` |
| `allowed_hosts` | `AllowedHosts` | `allowedHosts` |
| `injection_location` | `InjectionLocation` | `injectionLocation` |

His Go names `AllowedHosts` and `InjectionLocation` become `allowedHosts` and `injectionLocation` in Java. The server's rules stay the same in every language: the networking type is `limited`, every allowed host is on `egress.allowed_hostnames`, and the injection location is present and equals `{"header": true}` in JSON.